After learning through customer discovery that the agent ecosystem needed shared patterns and principles, Dexter Horthy wrote down what HumanLayer had learned from building production agent systems. The resulting guide set out best practices for context engineering, then an emerging discipline, and went viral after its April 2025 release, Anthropic reported. Horthy titled it "12-Factor Agents: Patterns of reliable LLM applications."